**Decision Guide: When to Invoke the Tripadvisor Plugin for Claude**

The Tripadvisor plugin connects Claude to Tripadvisor's hotels data. Its marketplace listing names four kinds of user query for which it should be invoked, and the questions below help match a request to one of them.

**Is the user researching hotels?** Hotel research is the first case on the list. The plugin has functions to search for hotels in an area and to retrieve hotel details and photos, along with availability and pricing.

**Is the user weighing one hotel against another?** Comparison is also a stated reason to call the plugin. A request such as "Which of these two hotels suits my trip better?" belongs here.

**Does the user want to know how a hotel is rated?** The listing includes rating checks, and the plugin can retrieve both reviews and review ratings.

**Is the question about what lies around a hotel?** Gathering contextual data about a hotel's surroundings is the fourth case, and the listing offers attractions and amenities as examples. The plugin has a function to retrieve nearby points of interest.

A yes to any of these means the request matches the listing's guidance for invoking the plugin. For a request that is harder to place, the stated purpose is a useful reference: the listing says the plugin's primary function is to base accommodation planning on factual, real-time data together with the opinions of other travelers.